The Conviso MCP Server, a Claude marketplace plugin that opens the Conviso Platform to Model Context Protocol (MCP) clients, lists six `get_` tools for projects and assets, plus two URL tools:

```
get_projects
get_project
get_project_types
get_project_statuses
get_asset
get_assets
create_project_url
create_issue_url
```

The first four relate to projects and the next two to assets. The last two are the URL tools, one named for projects and one for issues.